A first-year research fellow has been asked to draft the plan for a Phase 2 drug trial, and she does not know which chapters it needs or in what order. The clinical-trial-protocol skill in Anthropic's anthropics/healthcare repository bundles an outline for this, the NIH/FDA clinical trial protocol template at `assets/FDA-Clinical-Protocol-Template.md`.

The template opens with a Statement of Compliance and then has 11 numbered sections: 1 Protocol Summary, 2 Introduction, 3 Objectives and Endpoints, 4 Study Design, 5 Study Population, 6 Study Intervention, 7 Study Intervention Discontinuation and Participant Discontinuation/Withdrawal, 8 Study Assessments and Procedures, 9 Statistical Considerations, 10 Supporting Documentation and Operational Considerations, and 11 References.

She should keep every section in this order and mark any that do not fit her trial as not applicable. The template's preface says a common structure makes review by oversight entities easier.